**Who joins the fragments, the SDK or the application?**

Streamed tool input from the Claude API arrives in string pieces, and something has to join them into a complete value. By default that job can go to the SDK, provided it offers an accumulator helper. Two answers move it into application code: "my SDK has no such helper" and "I want to decide exactly how the input gets assembled." Either one points to the manual pattern, in which the application appends each `partial_json` fragment from `input_json_delta` events and runs a guarded parse at `content_block_stop`.